**Editing context while the server holds the history**

Nearly all context editing is unavailable once a conversation on the Claude Messages API is stored server-side through the `thread` field. A developer whose requests depend on such edits has to drop either the edits or the thread. One combination survives in the message threads beta (header `message-threads-2026-08-12`), and both halves of it matter: the edit type has to be `clear_thinking_20251015`, and its setting has to be `keep: "all"`. Anything else in context editing belongs on requests sent without `thread`.